A typo discovered in a prompt template after submission is a reason to stop a Claude Message Batch. The batch ID is all that Anthropic's Python example hands to the SDK for this. What returns is a batch object, and its `processing_status` field reads `"canceling"`. The method that does this is `client.messages.batches.cancel`.

```python
message_batch = client.messages.batches.create(requests=requests)

stopped = client.messages.batches.cancel(message_batch.id)
print(stopped.processing_status)  # "canceling"
```